**Whose country, and in what form**

Hannah's language-learning company is based in one country and serves learners in many others. Her database stores values such as "us" and "United States", and she is unsure what to send when she registers a learner with the Claude API.

On `POST /v1/user_profiles`, the optional field `external_user_details.country` is the country of the entity the profile represents, not the country of the platform. It takes an ISO 3166-1 alpha-2 code in upper case, so both of her values become `US`.

```json
{ "external_user_details": { "country": "US" } }
```

The API checks only the form, two uppercase ASCII letters matching `^[A-Z]{2}$`. A well-formed but wrong code would pass that check, so Hannah gets the mapping right in her own code. `external_user_details` is not accepted under the legacy `user-profiles-2026-03-24` and `user-profiles-2026-08-18` beta headers.